**Why do the 400 error and `input_transformations` give different positions for what looks like the same thinking block on the Claude API?**

They count messages differently. The "bound to a different conversation" error, which starts with a location such as `messages.1.content.0`, treats a `role: "system"` message as part of the message before it. It does the same with a second consecutive message of the same role. In a history with either shape, the number in the error can therefore be lower than the index in your `messages` array. An `input_transformations` entry, which lists a block the API dropped under the beta `"drop_block"` setting, has a `path` that counts every message separately. If you're deleting thinking by hand from such a history, remove every `thinking` and `redacted_thinking` block.